An in-house lawyer with one client has no need for matter isolation, so finding `Enabled` set to `✗` is treated as normal rather than as an error in Anthropic's claude-for-legal product-legal plugin. Claude's instructions in that case are to say that workspaces are off and to point multi-client users to a private-practice setting through this command:

```
/product-legal:cold-start-interview --redo
```

The value comes from the `## Matter workspaces` section of `~/.claude/plugins/config/claude-for-legal/product-legal/CLAUDE.md`. Reading that file is the first instruction in the `matter-workspace` skill, which goes no further while the feature is disabled.